**We're leaning toward whichever cloud we already have an account with for self-hosted Claude Managed Agents. Anything to verify before committing?**

Yes: look at feature support by inference provider first. The inference provider is the service that receives your server's model calls, chosen with `inference.provider` from `anthropic` (the default), `bedrock`, `vertex`, `foundry`, and `gateway`. Certain tools and agent settings depend on which one is configured.

Model IDs can give the impression that providers are interchangeable, because the server translates a Claude API ID such as `claude-opus-5-6` for any provider that serves that model. That translation covers the model's name. It doesn't tell you whether the tools and settings in your agents are supported, so list what your agents use and check it against the candidate provider before you choose.